**Q: I'm fairly new to C++ and just started on a Zoom Meeting SDK app for Windows. Do I really put Zoom's headers last, after Windows and the standard library?**

That's right. The Windows build-errors guide in the Zoom plugin for Claude (anthropics/knowledge-work-plugins) sets out a four-step order and calls it mandatory in every file. `<windows.h>` comes first, `<cstdint>` second because it supplies `uint32_t`, other standard headers third, and the Zoom SDK headers last:

```cpp
// 1. Windows header FIRST
#include <windows.h>

// 2. Standard int types SECOND (for uint32_t)
#include <cstdint>

// 3. Other standard headers
#include <iostream>
#include <vector>

// 4. Zoom SDK headers LAST
#include <zoom_sdk.h>
#include <meeting_service_interface.h>
```

The SDK headers use `uint32_t` without including `<cstdint>` themselves, so it has to appear before them.